To tell a person's change to a Security posture attestation from an automatic one in Anthropic's Compliance API, read the `actor` of the Activity Feed activity. When a person records, changes, saves again, or clears the organization's attestation for a security control, the actor is a `user_actor`. When the change is automatic, as with the `lapsed` action for an attestation that ended without a person, the actor is a `system_actor`. Both kinds arrive under the type `org_security_control_attestation_updated`.